**I saved a change to one of our Claude Enterprise custom roles five minutes ago and my teammate says nothing is different on her end. Did the save fail?**

Five minutes is too early to tell. Edits to a custom role in a Claude Enterprise organization can take as long as 15 minutes to take effect, so the access your teammate sees may lag behind what you configured under Organization settings > Roles.

Her browser is the second thing to check. Members may need to refresh it before updated access shows up. Wait out the 15-minute window, ask her to refresh, and have her look again before you start troubleshooting the role itself.